**Is previewing `agent.thinking` in Managed Agents useful for anything? My colleague says the thoughts arrive in the final event if not in the deltas.**

They arrive in neither place. When a Claude Managed Agents stream connection lists `agent.thinking` in `event_deltas[]`, it receives one `event_start` meaning "thinking has started", and no `event_delta` events follow it. The buffered `agent.thinking` event that concludes the preview has no thinking content either, so there is nothing to read out at any point.

What it offers is a progress signal. A chat interface can, for example, show a "thinking" indicator on the `event_start`, which tells the user that work is under way. For visible incremental text, preview `agent.message`, the type that does produce deltas.